A call-center supervisor at a regional utility says his staff message each other all day in Microsoft Teams. He has heard that a Claude plugin for support work comes with Slack, and he asks whether that rules his team out.

It does not. The Customer Support plugin in anthropics/knowledge-work-plugins has a chat category, written as the placeholder `~~chat` in its files. Slack is the server included for chat, and Microsoft Teams is the one other option listed.

The placeholder stands for whatever chat tool the user connects, since the plugin describes its workflows by category and not by product. Its `.mcp.json` pre-configures specific MCP servers, but any MCP server in the category works. The supervisor's team would connect an MCP server for Microsoft Teams, and `~~chat` would then refer to it.